To follow marketplace plugin installation ahead of the first turn, a TypeScript Agent SDK application needs `CLAUDE_CODE_SYNC_PLUGIN_INSTALL` to be set. The whole install then opens with a `started` status and closes with `completed`. Results for single marketplaces come as `installed` or `failed`, and those two carry a `name`. These events are system messages with subtype `"plugin_install"`, and their type is `SDKPluginInstallMessage`.

```typescript
if (message.type === "system" && message.subtype === "plugin_install") {
  if (message.status === "installed" || message.status === "failed") {
    console.log(message.name, message.status);
  }
}
```